# Design Note: A Multilingual Support Bot on Claude

**Goal.** A software company wants to answer customers in Spanish, Japanese and Arabic.

**One bot or three.** The design uses one chatbot, since a single Claude customer support bot can serve people in many languages. Each customer selects a language, and the application interpolates that selection into the system prompt, the instruction that stays in force across the conversation's turns.

**API and platform.** The team is considering both the Messages API and Claude Managed Agents. Language handling adds no configuration to Managed Agents, where multilingual support is always on, and the Messages API has it always on as well. The platform determines which routes are listed:

- The Claude API, Claude Platform on AWS and Claude Models on Google Cloud (Anthropic managed) offer multilingual support with all models by way of the Messages API and Managed Agents alike.
- Microsoft Foundry, Claude Models on Google Cloud (Google managed), Amazon Bedrock and Amazon Bedrock (bedrock-runtime) offer it with all models through the Messages API, and list no other API for it.

To keep Managed Agents as an option, the team will look at the first three platforms. A design built on the Messages API has multilingual support on all seven.

**Model.** The three target languages do not force a particular model, because multilingual support comes with all of them. The team will instead compare model tiers, looking at how good the Spanish, Japanese and Arabic answers are and balancing that quality against what each tier costs and how quickly it responds.